**My manager remembers that handling health data with Claude meant getting zero data retention first. HIPAA readiness is already enabled for us, so is a ZDR request still on the to-do list?**

You can take it off. HIPAA-ready access to the Claude API is designed as an alternative to zero data retention (ZDR) for organizations that handle PHI (protected health information). With HIPAA readiness enabled, your organization gets access to the supported API features while maintaining the privacy and security protections that HIPAA requires, and ZDR is not needed on top of it.

The word "supported" matters. HIPAA readiness covers its own list of features, which differs from the ZDR list. A feature that is not HIPAA eligible, such as the Files API or batch processing, stays outside the arrangement, so PHI must not be sent through it.